**Q: I'm curious about the cause. Why would Claude Code on Amazon Bedrock open one AWS SSO sign-in tab after another? It seems to happen when I'm on the office VPN.**

The VPN is a plausible culprit. Corporate VPNs and TLS inspection proxies can interrupt the SSO browser flow, which leaves your AWS credentials expired. When Claude Code makes a later request and finds them still expired, it runs `awsAuthRefresh` from your settings file again, and that opens one more browser tab. The cycle can repeat as long as the sign-in keeps getting interrupted.

To break the loop, take `awsAuthRefresh` out of the settings file and run `aws sso login --profile=your-profile-name`, using your AWS profile's name, before starting Claude Code.